"THINK VERY HARD ABOUT THIS" appears three times in the system prompt of a custom bicycle shop's frame-geometry assistant. Its developer added the lines because she knew no other way to ask Claude Opus 5.6 to put more work into each fit calculation.

Claude Managed Agents (beta) has a configuration field for this, called `effort`. It belongs inside the agent's `model` object, next to the model's `id`, when the agent is created. There are five levels: `low`, `medium`, `high`, `xhigh` and `max`. Each can be written as a plain string or as an object with a `type` key, so both of these Python values are accepted by `client.beta.agents.create`:

```python
model={"id": "claude-opus-5-6", "effort": "high"}
model={"id": "claude-opus-5-6", "effort": {"type": "high"}}
```

Her current bare string, `model="claude-opus-5-6"`, has no place for a level, so she has to switch to the object form first.